A backend developer wants shorter-lived tokens for her production pipeline. She also tried extracting named values from token claims in the same request and received a 400.

The Claude API's beta Update Federation Rule endpoint, `POST /v1/organizations/federation_rules/{federation_rule_id}`, edits a federation rule, which mints OAuth tokens for an external OIDC identity. The returned object includes the `name` slug (such as `prod-deploy-pipeline`), `description`, `oauth_scope`, numeric `token_lifetime_seconds`, and `attributes`, a map of names to strings.

Her error came from `attributes`: it appears in the response but is not yet supported, and any non-empty value is rejected with 400. She should drop it and send only the lifetime, between 60 and 86400 seconds:

```json
{ "token_lifetime_seconds": 900 }
```

The call needs an `org:admin` OAuth token, not an Admin API key. That token manages rules whose `oauth_scope` is `workspace:developer` or `workspace:inference`; other scopes may need a Console session.